**Q: I assumed every growth-pulse report ends with three urgent to-dos. Even in a slow month?**

No. The growth-pulse skill in Anthropic's small-business plugin warns against manufacturing three actions on a quiet month. If every report produces three urgent actions, the owner learns they are filler and stops reading them. As the skill puts it, "The credibility of the recommendation is the asset."

Its bad example offers generic advice unprompted by any number: test a new ad channel, review pricing, think about a referral program. The good example names one item backed by data:

```
1. Nothing urgent this week. The engine is steady.
   The one thing worth watching: referral share has grown three months running
   with no effort behind it. Worth a deliberate test next month.
```